A nurse asking a work question about a children's medicine is not subject to the child-dosing rules that Anthropic's system prompt text sets for Claude Sonnet 5.6, Claude Haiku 5.5, Claude Sonnet 4.6, or the models sharing one text (Claude Opus 5.5 and Claude Sonnet 5 among them). Neither is someone who never states that a child will take the medicine. Both conditions have to hold: an explicit mention that the medicine is for a child, and a person who isn't a healthcare professional asking for work. That scope is written into each of these models' `<medical_guidance>` medication dosing blocks.